Priyanka owns her architecture practice's Team workspace on claude.ai. Her staff are moving to Claude Desktop on third-party (3P) and keep asking her to unlock their chat history so they can take it along. She has no idea which switch they mean.

They need member data export, which is off by default on Team and Enterprise workspaces. On claude.ai, Priyanka goes to **Organization settings > Data and privacy** (https://claude.ai/admin-settings/data-privacy-controls) and turns on the **Allow members to export their own data** toggle. Only workspace owners see this control, so an ordinary member can't do it for her. Members can then export their own conversations and import them into Claude Desktop on 3P. If she opens that page as an owner and the toggle isn't there, she can't turn on member data export herself and needs to contact Anthropic support. In a HIPAA-ready organization, it can't be turned on.